**A conversation at the whiteboard: letting Claude fix the file**

Priya had a complaint: Claude kept telling her what was wrong in `primes.py`, and she kept retyping the fixes. Tom replied that the text editor tool on the Claude API exists for this case, when Claude should work directly on files instead of only proposing changes. He added that it handles viewing, creating and editing, and that any text file qualifies, code or not.

She asked whether it was limited to typos. He said debugging with the tool reaches from syntax errors to logic issues, and that refactoring is covered too, through targeted edits for structure, readability and performance. Then he wrote out the Python SDK call:

```python
client = anthropic.Anthropic()

response = client.messages.create(
    model="claude-opus-5-6",
    max_tokens=1024,
    tools=[{"type": "text_editor_20250728",
            "name": "str_replace_based_edit_tool",
            "max_characters": 10000}],
    messages=[{"role": "user",
               "content": "There's a syntax error in my primes.py file. Can you help me fix it?"}],
)
```

He noted that her application would execute the commands that come back, and that the optional `max_characters` truncation setting needs `text_editor_20250728` or later.

Priya's project used Haiku, so she wondered about the `model` line. Tom confirmed that claude-haiku-5-5 and claude-haiku-4-5-20251001 both support the tool. Among Sonnet models, he listed claude-sonnet-4-6, claude-sonnet-5, claude-sonnet-5-5 and claude-sonnet-5-6. For Opus, support covers claude-opus-4-5-20251101, claude-opus-4-6, claude-opus-4-7, claude-opus-4-8, claude-opus-5, claude-opus-5-5 and claude-opus-5-6. Several Fable and Mythos models support it as well.